Kofi, who writes software for a furniture workshop, has computed a length in feet and wonders how to hand the number back to Claude. His first draft ends with a bare `return result`.

His code is the handler of a custom tool in the TypeScript Claude Agent SDK, the async function passed as the last argument to `tool()`. On success, such a handler returns an object with a `content` array of blocks. A text block has `type: "text"` and a `text` string:

```typescript
const result = fn(args.value);
return {
  content: [
    {
      type: "text",
      text: `${args.value} ${args.from_unit} = ${result.toFixed(4)} ${args.to_unit}`
    }
  ]
};
```

In this snippet `fn` is the conversion function and `args` holds the arguments Claude supplied. The string repeats the input value and both units, with the result formatted to four decimal places. The array can also carry `image` or `resource` blocks.